A family-history app gives Claude Opus 5.6 a server-side tool, meaning one that runs on the server instead of in the app's code. On long ancestor hunts, a response comes back that is unfinished but leaves the app nothing to execute. The developer wonders whether to send a made-up tool result to get it moving.

The response's `stop_reason` is `"pause_turn"`, the Claude API's signal that a server-side tool reached its iteration limit. No `tool_result` message belongs here. A manual loop appends only the assistant turn and sends the request again:

```python
if response.stop_reason == "pause_turn":
    messages.append({"role": "assistant", "content": response.content})
    continue
```

Place this check ahead of any test that ends the loop for lack of `tool_use` blocks. In the Python SDK's tool runner, `client.beta.messages.tool_runner(...)`, resuming is automatic from `anthropic` 1.1.0.